**Getting a second thread that begins with the same conversation**

A user who wants to try a different approach needs a new thread that already holds everything said so far. In the Python Claude Agent SDK (v0.1.51 onward), that copy comes from `fork_session()`, which returns an object carrying the new ID as `session_id`. To check that the history carried over, load each ID and compare the counts:

```python
original = get_session_messages(source, directory=DEMO_DIR)
copied = get_session_messages(fork.session_id, directory=DEMO_DIR)
print(len(original), len(copied))
```

`fork` is the value returned for the session ID `source` in the project directory `DEMO_DIR`. A Claude Cookbook demo that ran this comparison counted 3 messages on each side.